A script that ships inside an Agent Skill should deal with problems itself instead of handing them back to Claude. It should also be clearly documented and handle errors in an explicit, helpful way, for example with a message like "Field 'signature_date' not found. Available fields: customer_name, order_total, signature_date_signed". Each value the script sets needs a reason behind it as well. Values that lack one are known as "voodoo constants," and a Skill should have none when it is shared.